**Porting memo: moving an eagerly streamed Claude tool from Python to Java, Go, Ruby, C# or PHP**

Our `save_report` tool began in Python on the Claude API's tool runner (beta). It sets eager input streaming, the per-tool option that lets a streamed request deliver tool input as it is generated, without the API first buffering and validating each parameter:

```python
@beta_tool(eager_input_streaming=True)
def save_report(path: str, contents: str) -> str:
    """Write a report to a file."""
    ...
```

A port has to carry over two things, and only one of them is visible in that code.

**The flag.** The Go, Java, Ruby, C# and PHP SDKs expose it as a field on the tool param type. Depending on the language, expect spellings such as `EagerInputStreaming`, `.eagerInputStreaming(true)`, `'eagerInputStreaming' => true` and `eager_input_streaming:`. A Ruby tool written as a `BaseTool` subclass declares `tool_options eager_input_streaming: true`.

**The schema check.** Because `save_report` has typed parameters, Python's `@beta_tool` compares the parsed input with the schema and never runs the function on input that fails. TypeScript's Zod-based `betaZodTool` gives the same protection. Other helpers check less:

| Helper | What can reach your code |
|---|---|
| Java annotated classes | input missing a required field |
| Go struct tags | input missing a required field |
| Ruby `BaseTool` | input missing a required field |
| PHP `BetaRunnableTool` | whatever was parsed |
| TypeScript `betaTool()` | whatever was parsed |

A Go version of `save_report` could therefore be invoked with no `contents`. For each helper in the table, either add validation at the top of `run` or leave `eager_input_streaming` off for that tool.